"Be the agent first" is one of the Outtake team's best practices for building long-running agents, drawn from its Claude-based Recon Agent cyber investigator. It means running the real task yourself and pulling domain expertise from customers and design partners, so there is a fixed standard of "good" to hold every later iteration against. A second Outtake practice asks whether each piece of complexity is earned: find the simplest working version, automate piece by piece, and add complexity only when results justify it, with the same discipline as traditional software.